**Sending 100 lines and saying how many there were**

A broad `find` or a `cat` of a long log can print far more text than fits comfortably within token limits. With the Claude API bash tool (`bash_20250124`), shortening is the application's job, since the API doesn't truncate tool results and rejects an oversized request. One approach keeps the opening lines and appends the full count, while leaving short output alone. The Python helper `truncate_output` implements it:

```python
def truncate_output(output, max_lines=100):
    lines = output.split("\n")
    if len(lines) > max_lines:
        truncated = "\n".join(lines[:max_lines])
        return f"{truncated}\n\n... Output truncated ({len(lines)} total lines) ..."
    return output
```